Web search and web fetch are exceptions to where tools execute in Claude Managed Agents (beta). Neither runs in the sandbox, the isolated workspace used for commands and files. Anthropic's side runs both, and this holds for a cloud environment as well as for a self-hosted sandbox, where your worker carries out the bash and file tool calls.